**Q: Linux, Claude Code, sandbox on. Claude starts a dev server in one Bash command, and a second command can't connect to it. Bug?**

That is how the sandbox works on Linux: a server is reachable only from the command that started it. A separate sandboxed command run afterwards can't get to that server. Claude Code 2.1.326 (November 16, 2026) improved the sandbox instructions that Claude receives on Linux so that they explain this limit. The release note described a change to what Claude is told, and the limit itself still applied. In practice, anything that needs to talk to the server has to run within the same command that launched it.